**Team conventions: Resumable Messages in our Java services**

Our Java services run on Claude Models on Google Cloud (Google managed) and use prompt caching with Resumable Messages, the beta feature (header `resumption-2026-10-08`) for continuing a paused turn in another request. These conventions apply to new code, each with its reason.

**Keep `.maxTokens()` steady within a turn.** On Google managed, changing `max_tokens` can cause another cache write. Java spells the parameter `.maxTokens()`. When reading code from other teams, look for `maxTokens` in PHP and `MaxTokens` in C# and Go.

**Build every request of a turn through one serializer.** The order of a request's JSON fields can also cause another cache write on Google managed, so we avoid code paths that order the fields differently.

**Don't describe per-request settings as a turn budget.** `max_tokens`, `server_timeout_minutes` and a server tool's `max_uses` each apply to one request. A comment or dashboard that presents any of them as the ceiling on a turn's cost is wrong and should be corrected in review.

**Record output per model.** After a refusal, another model can take over the turn and start the refused text again. We pay for what both models produced, so cost logs carry the model next to the output count.

**Label the feature as beta in service documentation.** It's provided under our agreement with Anthropic, such as the Commercial Terms of Service, together with the Beta Services section of the Service Specific Terms. Link both from the service's README.